Trying a few prompts against a furniture-assembly helper shouldn't require a web front end, yet its developer has started mocking one up. The `ant` CLI can already hold a conversation with an agent on self-hosted Claude Managed Agents. With the agent's ID in `AGENT_ID` and the environment's ID in `ENVIRONMENT_ID`, he creates a session, stores its ID, and connects:

```bash
SESSION_ID=$(ant beta:sessions create --agent "$AGENT_ID" \
  --environment-id "$ENVIRONMENT_ID" --transform id --raw-output)
ant beta:sessions connect "$SESSION_ID"
```

The second command opens a chat view of the session, where he types messages and reads the agent's replies. Pressing Ctrl+C exits the chat, and the session keeps running.

One condition applies: `ant beta:sessions connect` needs an interactive terminal. Where none is available, `ant beta:sessions:events send` sends a message and `ant beta:sessions:events list` reads the reply.